**Q: `outsideLoop: true` in a `ScheduleWakeup` result. Meaning?**

It means the call set or cancelled a wakeup that isn't part of a `/loop`. The flag therefore applies in both directions: to a call that scheduled a wakeup and to one that cancelled. In the Claude TypeScript Agent SDK, it is an optional boolean on `ScheduleWakeupOutput`:

```typescript
function isOutsideLoop(output: { outsideLoop?: boolean }) {
  return output.outsideLoop === true;
}
```

The `outsideLoop` field requires Claude Code v2.1.354 or later. The TypeScript Agent SDK version tracks the Claude Code version it bundles, so with the bundled binary you need the SDK release with the same patch number or later, which is v0.3.354.